**Back in a different directory with an unset variable**

Midway through a task, an application may notice that a command from Claude runs outside the directory it had changed into, that a previously exported variable is empty, and that a server started earlier has stopped. All three symptoms match a session that was just replaced. In the Claude API bash tool (`bash_20250124`), handling `restart: true` means killing the shell and starting another, and the new session begins without the former working directory, environment variables or running processes.